An administrator looking for a setting in a Claude Enterprise deployment can work out its location from the kind of change involved. Changing what a group is allowed to do happens in Organization settings. Changing who is in a synced group happens in the identity provider, the system that holds the company's group definitions. Managing API access happens in Claude Console. Those are the three administration surfaces for Claude Enterprise. The managed settings for Claude Code are a fourth, and the platform lead owns them.